A run that stalls on a question at 4am delivers nothing, and the plant learns of it only at the meeting, an outcome that Claude for Manufacturing rates as worse than a partial report. Its overnight run therefore settles the date range alone, reading it from the plant's `## Plant context` block and stating the choice. If that block is absent, the most recent complete production day in the exports is reported, the freshness banner notes this, and "no plant profile" appears as a gap. Today's date is excluded for lack of data. The skill with these instructions is `morning-plant-pulse`.